**Where registry-browser gets its registry list**

`registry-browser`, the Legal Builder Hub skill that searches for community legal skills, begins by loading the plugin's configuration file and reading the list of watched registries from it. Watched registries are the skill collections it will search. The plugin is `legal-builder-hub` in Anthropic's anthropics/claude-for-legal repository, and the file's path is:

```
~/.claude/plugins/config/claude-for-legal/legal-builder-hub/CLAUDE.md
```